In a script, the line after `helm install` does not run until credential setup for the MCP tunnel has finished, provided the chart is installed with programmatic access (MCP tunnels are a research preview on Claude Platform). Looking for the Job after a successful install turns up nothing, as Helm deletes it automatically. A failure reported as a hook error is addressed under setup component authentication failures in troubleshooting. All three behaviors follow from the setup component running as a pre-install hook Job.